**Taking the first 50 message batches, whichever page they are on**

A report that needs 50 message batches from the Claude API should not have to care where one page of results ends and the next begins. The synchronous client in the Anthropic Java SDK can fetch additional pages automatically while the code deals only with items. The method that does this is `autoPager()`, which can also be used directly in a `for` loop as an Iterable.

```java
import com.anthropic.models.messages.batches.BatchListPage;

BatchListPage page = client.messages().batches().list();
page.autoPager().stream().limit(50).forEach(batch -> System.out.println(batch));
```